# Code review: user profile sync job on Anthropic Ruby SDK 2.18.0

The pull request upgrades anthropic-sdk-ruby to 2.18.0 (2026-12-07). The job reads a `profile` from the beta user profiles resource:

```ruby
PROFILE_BETA = "user-profiles-2026-09-04"

ref       = profile.external_id
onboarded = profile.external_user_onboarded_at
grants    = profile.trust_grants
```

**Comment 1, blocking.** All three fields were removed in 2.18.0, and the type behind `trust_grants` went with them. The replacements are:

```ruby
ref       = profile.external_user_details.reference_id
onboarded = profile.external_user_details.onboarded_at
programs  = profile.programs
```

**Comment 2, blocking.** Drop `PROFILE_BETA`. As of 2.18.0, passing `user-profiles-2026-09-04`, or the earlier `user-profiles-2026-08-18`, returned that older format, which the SDK's types do not describe. The resource no longer sends a beta value by default, and it has the generally available fields plus `policy_attestations`.

**Comment 3, for later.** If the job starts to read or write `policy_attestations`, it must pass the beta value `platform-efs-attestation-2026-11-05`. A value is an object, and null withdraws it. The eligibility list methods (list, retrieve, download) send that beta value on their own, and 2.18.0 gave them typed errors.

**Comment 4, suggestion.** Listing workspaces accepts a `user_profile_ids` filter as of 2.18.0, which suits a job that starts from profiles. Where the job touches workspaces, two error codes are worth handling: `storage_capacity_reached`, added on workspaces in 2.18.0, and `user_profile_cleared`, added to workspace updates in 2.15.0 (2026-11-30).